While sketching the data flow for a board-game rules assistant, a hobbyist developer guesses that text shown live as it is typed is fleeting, and that nothing remains once the browser tab closes. He labels the whole path "not stored".

That label is wrong for Claude Managed Agents. The live text comes from event deltas, a beta feature (header `managed-agents-2026-04-01`) that previews response text during generation. It belongs to a session, and sessions are stateful resources: their transcripts persist until you delete them.

Event deltas are not eligible for Zero Data Retention (ZDR). There is one exception, which is self-hosted Managed Agents under Legacy ZDR. The diagram should show the transcript as kept, and if he wants old test games cleared out, deleting them is a step he has to take himself.